A backlog of more than 100 items is the point at which the Canopy app should virtualize the list with react-window, and 200ms is the debounce set for its search input. Charts and other heavy components load lazily, costly calculations like sprint velocity get memoized, and big lists can be paginated where needed. Caching, background refetching and optimistic updates are left to React Query. All six points form the performance guidance of the Canopy build plan, found in Anthropic's archived riv2025-long-horizon-coding-agent-demo repository.